# `PermissionRequestHookInput` in the TypeScript Agent SDK

`PermissionRequestHookInput` describes what a `PermissionRequest` hook receives in the TypeScript Agent SDK. It extends `BaseHookInput` with two required data fields: `tool_name`, a string, and `tool_input`, typed `unknown`. Two further fields may be missing. `permission_suggestions` is an array of `PermissionUpdate` values, and `mcp_server` holds a `McpServerProvenance` value, where MCP stands for Model Context Protocol. The `hook_event_name` is the literal `"PermissionRequest"`.

```typescript
type PermissionRequestHookInput = BaseHookInput & {
  hook_event_name: "PermissionRequest";
  tool_name: string;
  tool_input: unknown;
  permission_suggestions?: PermissionUpdate[];
  mcp_server?: McpServerProvenance;
};
```